**Redrawing a run dashboard from past events**

A dashboard for workflow runs (executions of agent-written, multi-agent programs) in Claude Managed Agents (beta) can be redrawn from the session's listed events. Show a run as not yet running when no status event exists for it. Treat "running" with caution after an interrupt, because a run that paused then might still appear that way. The progress display comes from `workflow_run.phase_started` and `workflow_run.phase_ended`, while the state column comes from `workflow_run.created`, `workflow_run.status_running`, `workflow_run.status_idle`, and `workflow_run.status_ended`.